# Decision guide: filtering Claude API usage by identity or by key

The Claude API's beta endpoint `GET /v1/organizations/analytics/usage` (Admin API key or `read:analytics` scope; not available with HIPAA readiness enabled) distinguishes the identity that usage is attributed to, called the actor, from the API key that authenticated the request. The right filter depends on which of the two the question concerns.

**What did a particular user or service account consume?** Use `actor_ids[]` with tagged IDs: `user_...` for a user, `svac_...` for a service account.

**What went through a particular API key in total?** Use `api_key_ids[]` with the `apikey_...` ID. It matches usage that the key authenticated, whichever identity received the attribution.

**What is attributed to the key itself?** Put the `apikey_...` ID in `actor_ids[]`. This result is narrower, because usage on that key that is attributed to a user or service account does not match.

**What ran without any key?** Add an empty entry, `api_key_ids[]=`, which also matches usage that no API key authenticated. Under `group_by[]=api_key_id`, that usage has a null `api_key_id`.

**What did federated identities consume?** They have no tagged ID, so `actor_ids[]` cannot select them. Send `actor_types[]=federated_actor`. The other accepted kinds are `api_actor`, `service_account_actor` and `user_actor`.

**Should deleted users disappear from a per-actor table?** Set `exclude_deleted_users=true` together with `group_by[]=actor`, which it requires. The default is false. It drops only rows whose `actor` is a `user_actor` with `deleted: true`; other actor types and null actors stay. Pages can then hold fewer than `limit` rows, so rely on `has_more` and `next_page` to continue.